**I heard that if I sign up for the Claude Console with my work email, I get forced into my employer's organization. True?**

That isn't how organization discovery works. When your business email address matches a discoverable organization, meaning an Admin has toggled Discoverable on for that email domain, the sign-up flow shows you the option to join. The choice is yours: join the organization or continue with a personal account.

If you choose to join, the organization's approval mode decides the next step. "Approve automatically" adds you immediately, while "Require admin approval" sends a request to the admin for review. Discovery isn't available for organizations with single sign-on (SSO) enabled, where existing provisioning settings remain in effect.